`ncr-writeup`, which writes nonconformance reports (NCRs) in Anthropic's Claude for Manufacturing plugin, lists the requests that should bring it into use. They are "write up this nonconformance," "we found bad parts," "raise an NCR," "the inspector rejected this lot," and "a customer is complaining about a part." A request to close a specific NCR by its reference also counts, and the skill's example of that is "close NCR-2026-0141."